**The install script printed something and changed nothing**

Rosa inherited a shared, non-GKE Kubernetes cluster and is preparing it for self-hosted Claude Managed Agents sandboxes. She ran the script that installs the Agent Sandbox controller, the component that creates sandbox pods:

```sh
sh sandboxes/kubernetes/install-agent-sandbox.sh --context CONTEXT
```

It listed an existing installation and left the cluster as it was. Another team had apparently installed the right version already, so the result puzzled her.

This is how `install-agent-sandbox.sh` behaves. When the cluster already has a controller or its CustomResourceDefinitions, the script changes nothing and prints what it found. The one exception is a controller whose image names the recorded digest. An image named by tag alone does not count, which explains Rosa's case: the other team's deployment referred to a tag. She finds out how that controller was installed, since one that Helm or another tool manages is changed with that tool alone.